An agricultural co-op is building a season-planning assistant. Most subtasks are simple lookups on seed varieties and pests, a few are hard analyses that need the strong model, and some requests bring a very long list of lookups. The developer wants one configuration that covers all three cases.

The `multiagent` block of a lead agent in Claude Managed Agents (beta) does this. Here `worker` is a previously created agent named "Web researcher" on `claude-haiku-5-5`, and the code uses the Python SDK:

```python
lead = client.beta.agents.create(
    name="Research lead",
    model="claude-opus-5-6",
    system="Delegate lookups to Web researcher. Start a workflow run when a few spawns cannot cover them. Spawn a copy of yourself only for a sub-analysis that needs your full capability.",
    multiagent={"type": "multiagent_20261001",
                "subagents": {"type": "enabled", "predefined_agents": [worker.id, {"type": "self"}],
                              "inline_agents": {"type": "disabled"}},
                "workflows": {"type": "enabled", "predefined_agents": [worker.id],
                              "inline_agents": {"type": "disabled"}}},
)
```

The `subagents` roster lists who the lead can delegate to in threads: the cheaper worker and copies of itself. The `workflows` entry lists the worker for workflow runs, which handle work with many pieces better than a roster. No orchestration code is needed, and the client still creates one session and reads one stream.